**Q: My plan is to ship our Sign in with Claude app to employees first, then flip it public in a few months. No downside, I assume?**

There is one. When you open an organization-only OAuth app to other people, your Claude Console organization's members can lose the ability to sign in until Anthropic approves the app.

If Anthropic has never approved it, the option you get under **Who can link** on the **Settings** tab is **Test users only**. Before saving that choice, put the members who most need access under **Test users**, which holds at most 10 people. Then publish the app for review. With a staff of 40, that can leave 30 people waiting on the approval. Sign in with Claude is in beta, and its behavior may change.